The 1-hour prompt cache has a most cost-effective usage pattern in Claude's Message Batches API, and it runs in three steps. First, gather the message requests that have a shared prefix. Second, send a batch holding a single request with that prefix and a 1-hour cache block, which writes the prefix to the 1-hour cache. Third, submit the remaining requests as soon as that batch is complete. The developer has to monitor the job to know when completion happens.